**API keys, logins and federation profiles fail differently**

An API key gets a clear refusal when the Anthropic Terraform provider uses it on service accounts, workspace service accounts or federation resources on the Claude API. A federation profile or login that lacks the `org:admin` scope gets "not found" for those same resources instead. "Not found" also comes back for a login that does hold `org:admin` when the person it belongs to has stopped being an organization admin.